The Rillet plugin in the Claude marketplace, which connects Claude to a Rillet general ledger, lists these creation tools among others on its page:

```
create_a_bill
create_a_bill_payment
create_a_contract
create_a_credit_memo
create_a_customer
create_a_product
create_a_vendor
create_a_vendor_credit
create_an_invoice
create_an_invoice_payment
create_field
create_field_value
```

Going by their names, the twelve tools cover bills, invoices, payments on each, contracts, credit memos, vendor credits, customers, products, vendors, fields and field values.